Cloning of a `github_repository` resource happens during session initialization in Claude Managed Agents (beta), so the code is in the container before the agent executes anything. From then on the agent can read and edit the files, and it commits and pushes by running `git` through the `bash` tool. The platform also caches repositories, which lets later sessions on the same repository start faster.